**Is Claude Sonnet 5.6 safe to build on, or could it be retired soon?**

*I'm picking a model for a project that will run through most of 2027. What is Sonnet 5.6's status, and how long will it stay around?*

Claude Sonnet 5.6 was released on December 21, 2026, and its status is Active (latest). Anthropic lists its retirement as not sooner than December 21, 2027, one year after release. That date is a lower bound, so it marks the earliest possible retirement and not a scheduled shutdown. A project that ends before then falls inside the period. On the Claude API you call the model with the ID `claude-sonnet-5-6`. Anthropic positions Claude Sonnet 5.6 as the best combination of speed and intelligence.